Every Monday, a platform engineer at an insurance company edits a list deciding which internal service calls her Claude agent gets to see. Teams add endpoints weekly, the total is in the hundreds, and she can no longer keep the list current.

Tool search suits this situation. The Claude Cookbook recipe "Tool search with embeddings" (November 24, 2025) suggests considering it when a tool library grows over time and manual curation becomes impractical. It also suggests it when an application must support domain-specific APIs with hundreds of endpoints, such as database operations, internal microservices or third-party integrations.

In place of a hand-picked list, Claude gets a `tool_search` tool. When Claude calls it, her code runs a semantic search with embeddings and returns the matching tool definitions, which Claude can use immediately. The recipe's implementation uses the Anthropic Python SDK with the beta header `anthropic-beta: advanced-tool-use-2025-11-20`.